**Making a conversation easier to read**

Harold, a retired engineer who writes a family history with Claude Desktop, liked his conversations in large type. He went looking for the option that used to enlarge the words in a conversation and couldn't find it anywhere.

The option was gone. Claude Desktop v6.6395.0 (2026-11-17) removed the Transcript text size setting. From that release, transcripts read at one size, with no separate control for their text.

Zoom is the way to make transcripts larger. Harold can stop searching the settings and zoom in until the conversation is comfortable to read. The same advice suits anyone who follows an older tip that names Transcript text size: on v6.6395.0 the setting isn't there, and zoom does the job.